Tomás missed a regional sales meeting and has only the presenter's file. He wants everything in it as readable text, including the tables, the numbers behind the charts and whatever the presenter wrote to say aloud.

The `pptx` skill in Anthropic's anthropics/skills repository includes a script for this, run from the skill's directory:

```
python scripts/slide_text.py deck.pptx
```

It outputs markdown with every slide's title, text, tables, chart data, picture alt text and speaker notes. Each slide gets its own block under a marker of the form `<!-- Slide number: N -->`, so Tomás can tell which slide a line came from. One limit applies to charts: for scatter and bubble charts the script gives series names only, without the data. It also reads `.potx` template files.